**Adding a member to a workspace: same path as listing, different method**

When a workspace needs a new member, the Claude API's beta organization endpoints take a POST request on the same path that a GET request uses for listing members. Here `{workspace_id}` is the ID of the workspace:

```
GET  /v1/organizations/workspaces/{workspace_id}/members
POST /v1/organizations/workspaces/{workspace_id}/members
```

The first line is List Workspace Members. The second line, the one that creates the member, is called Create Workspace Member.